**Mapping which traffic the limits cover**

Before a rollout, network engineer Mei is drawing up a list of what her company's restrictions on coding sessions do and don't cover. She assumed that everything a session does passes through the same restrictions as terminal commands.

In Claude Desktop Code sessions, the sandbox limits shell commands, and Claude Code's own connections for inference, telemetry, and plugin updates run outside it. Two more items depend on what the administrator enables:

- **iOS Simulator**: if it is turned on, Claude's simulator tools run outside the sandbox.
- **Code Mode**: if the administrator allows Code Mode where the sandbox is required, Claude's scripts run outside the sandbox as well.

Mei's mobile team wants the iOS Simulator, so she lists the simulator tools as unsandboxed, alongside the three kinds of connection that Claude Code makes for itself.